**Our model picker dropdown is filled by `client.models.list({ betas: [beta] })` in TypeScript. What should that line become for the `2026-10-21` upgrade?**

Insert `.beta` after `client` and keep the argument unchanged:

```typescript
// Before
const page = await client.models.list({ betas: [beta] });

// After
const page = await client.beta.models.list({ betas: [beta] });
```

The reason is that `@anthropic-ai/sdk` 1.0.0, the first TypeScript SDK release on Claude API version `2026-10-21`, removed the `betas` property from `Anthropic.ModelListParams` and from `Anthropic.ModelRetrieveParams`. A call that retrieves a single model with a beta header therefore needs the same move to `client.beta.models`. If your dropdown code is typed against `ModelInfo`, note that the beta methods return `BetaModelInfo`.